**The stop button leaves a request hanging in the trace**

Readers of a bedtime-story app can tap "stop" while Claude's story is still arriving. Each tap leaves a request that never seems to end in the trace view. The timings recorded for reading text aloud also appear next to the request instead of under it.

Both symptoms follow from how the Anthropic SDK traces a stream with OpenTelemetry. The `anthropic.messages.create` span, the SDK's record of the request, ends only when your code has read the whole stream or closed it. When the reader taps stop, the app must close the stream.

Spans that your code starts while reading the stream are siblings of the SDK span, not its children. To group the read-aloud spans with the request, start one span of your own that surrounds both the call and the read loop.